To make a Claude model think more or less under adaptive thinking, a developer picks a named level and does not supply a number of tokens. The most thinking comes from `max`, followed in descending order by `xhigh`, `high`, `medium`, and `low`. Check model support before choosing `max` or `xhigh`, since it differs by model. The setting that holds the level is `effort`, nested in the Messages API field `output_config`, as in this request fragment:

```json
{
  "thinking": {"type": "adaptive"},
  "output_config": {"effort": "medium"}
}
```